Reusing the same test cases in later prompt evaluation steps is easy once they are written to a file. After Claude produces the tasks through `generate_dataset()`, a function defined in Claude Academy's "Claude with Google Cloud's Vertex AI" course, Python's `json.dump` saves them:

```python
dataset = generate_dataset()

with open('dataset.json', 'w') as f:
    json.dump(dataset, f, indent=2)
```

Running this in the notebook leaves every generated test case in one file in the notebook's directory, named `dataset.json`.